A workflow run can appear on a self-hosted Claude Managed Agents server even though no user requested it. Agents with dynamic workflows, the beta feature for scripting many agents in the background, are able to start runs unprompted. To see which agents can do this, check the multiagent type. Any agent whose type is `multiagent_20261001` has workflows, except when its definition switches them off.